**Q: When a Claude Code cloud scheduled task runs, which code does it check out, and where do its changes end up? I'm worried it commits straight to my default branch.**

By default it doesn't push there. Each run begins from a fresh clone of your default branch and pushes to a `claude/` branch, unless your prompt names another branch.

Pull request triggers are the exception for the starting point. If a GitHub pull request event fires the run, the pull request's repository starts from that pull request's head commit in place of the default branch. This holds only when that repository is the first one in the scheduled task.

Cloud scheduled tasks, formerly called routines, are a research preview, so this behavior may change.